**When tools revert after compaction in a Ruby tool runner**

In rare cases, the model returns to the original `tools:` list after a conversation is compacted, and the Anthropic Ruby SDK's beta tool runner does not notice. This happens when the compaction response lacks `tool_changes` even though the summarized messages included additions or removals. Repeating the `#add_tools` or `#remove_tools` call (`inline-tools-2026-09-15` beta) restores the change. Normally, a tool change from the turn on which compaction is scheduled travels with the compaction request and persists for the runner; changes pending at the end of a run are never sent. The scheduling method is `#compact_before_next_turn`, from the `compact-2026-09-04` beta.